Seven tools come with the connector that brings live request for proposal (RFP), due diligence questionnaire and security questionnaire projects into Claude. They are named `get_project`, `list_content`, `list_content_usage`, `list_projects`, `list_requirements`, `list_tags` and `search_content`. This set belongs to the AutoRFP.ai connector, which appears in the Claude marketplace and is open to users with an AutoRFP.ai account.